**Files API for repeated citation requests (Python SDK)**

The Files API stores a document after a single upload, and later Claude Messages API requests refer to it by `file_id`. The file ID is the `id` that the upload returns. For citations, the reference goes in the `source` of a `document` block, and the same ID can serve many requests:

```python
{
    "type": "document",
    "source": {"type": "file", "file_id": file_id},
    "title": "Document Title",
    "citations": {"enabled": True},
}
```

Plain text and PDF documents can both be referenced this way.